Claude Opus 3 is a Claude model whose deprecation Anthropic announced on June 30, 2025. The announcement was made for the Claude Platform, which covers the Claude API, the client SDKs and the Claude Console. It came a little over a month after Claude Opus 4 and Claude Sonnet 4 launched on May 22, 2025.